**How new versions reach the directory** is a setting on the **Review and submit** step of a plugin submission to Anthropic's directory. It offers **GitHub push webhook**, selected by default, and **Scheduled check only**. With either option, the directory also checks the tracked branch or tag, the one it follows for new versions, for new commits on a schedule.